**Postmortem: a wrong total from a catering quote tool on Claude Opus 5.6**

This is an illustrative incident write-up for an app on the Claude API that uses adaptive thinking, where Claude chooses per request whether and how long to reason.

**What happened.** The tool ran at `low` effort and told the model to return only a number. One multistep quote came back with a wrong total.

**Cause.** Effort is the main control over how often and how deeply Claude thinks. At `low`, Claude thinks as little as possible and skips thinking where speed matters most. At `medium`, it thinks a moderate amount and may still skip routine questions. At either level, Claude Opus 5.6 occasionally skips steps and miscalculates when asked for just a number.

**Fix.** The prompt now has the model work out its calculations, which prevents this error.

**Proposals that were rejected.**

1. *Raise effort and treat a thinking block as certain.* Effort is the right first setting to review, but none of `low`, `medium`, `high`, `xhigh` or `max` guarantees one.
2. *Move to Claude Sonnet 5.6 and end messages with `Answer directly without deliberating.`* On Claude Sonnet 5.6, a request for a direct answer can cause mistakes in multistep calculations. That model's thinking is reduced by opening the conversation with the system prompt text from its prompting guide.

**Note for future changes.** Prompt guidance comes after effort, when the chosen level still yields too much or too little thinking. A system prompt line affects every turn, for example: "Thinking adds latency and should only be used when it will meaningfully improve answer quality, typically for problems that require multistep reasoning. When in doubt, respond directly." A line ending a user message affects that turn alone and leaves the cached prompt untouched.